**How to point a query at a table on each warehouse**

Naming a table correctly depends on the engine. Two dialects call for backticks, placed differently: one pair around the whole name in BigQuery, and one pair around each part in MySQL.

```
`project.dataset.table`   -- BigQuery
`database`.`table`        -- MySQL
```

Snowflake writes `DATABASE.SCHEMA.TABLE`. PostgreSQL and Redshift write `schema.table` and follow a lowercase convention. Databricks/Spark SQL writes `catalog.schema.table` with Unity Catalog, or `schema.table`. These forms come from `references/sql-dialects.md`, part of the data-context-extractor skill in the data plugin of Anthropic's knowledge-work-plugins repository.